A sales director remembers hearing years ago that his state allows employers to stop departing reps from joining rivals. He asks in-house counsel to approve an offer that also bars poaching customers and colleagues.

Step 3 of the hiring-review skill, in the employment-legal plugin of Anthropic's claude-for-legal repository, deals with these restrictive covenants. It separates them into types: non-compete, customer non-solicit, employee non-solicit, confidentiality/trade-secret and IP assignment. Each has its own rules.

The skill tells Claude to research enforceability before advising, identifying the currently operative rules in the employee's jurisdiction for every covenant in the offer. It specifically warns Claude not to rely on prior memory of which states permit non-competes. Its reason is that non-compete enforceability has shifted in multiple states in recent years through legislation, agency action and litigation.